**Claude's hookups to my Android apps are being flaky and I can't pin down which part. Is there a catch-all thing to try?**

Two general fixes apply to problems with the features that connect Claude for Android to your messaging, email, calendar, alarm, timer, maps and Health Connect apps. One is to restart Claude for Android. The other is to update it to the latest version from the Google Play Store. If the problem turns out to be tied to one feature, there are narrower checks too. For example, clear the Claude cache when sharing options for messages are missing, or review "Do Not Disturb" when alarms aren't being created.